Claude Fable 5.1 and Claude Fable 5 can both use the computer use tool, Claude's screenshot, mouse and keyboard interface to a desktop, with available (non-beta) status on seven platforms. Those are the Claude API, Claude Models on Google Cloud (Anthropic managed), Claude Models on Google Cloud (Google managed), Microsoft Foundry (hosted on Anthropic), Amazon Bedrock, Amazon Bedrock (bedrock-runtime) and Claude Platform on AWS. The exception is Microsoft Foundry (hosted on Azure), which lists neither Fable 5.1 nor Fable 5 for this tool.